A low-code form at a real estate brokerage lets office managers choose how Claude joins their Slack channel. It passes the selected word straight into the request, and every submission returns `400`.

The Claude Tag API (a beta for Claude Enterprise organizations only) expects `reply_mode` to be an object with a `type`. Three malformed shapes get `400` on channels and workspaces alike: a bare string such as `"automatic"`, an object with no `type`, and an object whose `type` is unknown. The known types are `automatic`, `mention_only`, `always_awake` and `thread`.

The form must wrap the word before calling Update Slack Channel:

```json
{"settings": {"reply_mode": {"type": "automatic"}}}
```

A correct shape can still be refused. Workspaces accept no non-`null` reply mode, some channels can't store one, and `always_awake` or `thread` may be unavailable in a given channel.